To be told when a daily review of agent sessions turns up new high-risk ones, or when that review leads to an agent being paused, configure your self-hosted Claude Managed Agents server for email. Connecting a mail server is a one-time task. It enables the alerts of risk detection, and doing it is one of the recommended practices for that feature.